**Tracing an agent or skill back to its plugin (TypeScript Agent SDK)**

When `getContextUsage()` attributes tokens to a subagent in `agents` or a skill in `skills.skillFrontmatter`, you may want to know which plugin contributed it. An ID shaped like `name@marketplace` answers that, and the TypeScript Agent SDK (v0.3.304 or later) puts it in the entry's `pluginId` field. The suffix isn't always a marketplace. If the plugin has some other origin, that origin follows the `@`; loading a plugin through the `plugins` option, for example, produces `inline`. A missing `pluginId` indicates an agent or skill that no plugin supplied.